**A link that turns out to be an archive**

Players using a game-modding helper paste links and ask Claude what is behind them. Occasionally a link points straight at a ZIP download, and the answer comes back as a size error that the developer expected only for oversized PDFs.

On the Claude API, the web fetch tool can receive content that is neither text, HTML nor PDF, and a ZIP file is one example. The API estimates whether such content fits in what remains of the context window. If the estimate says it won't, the result can be an error with the code `content_too_large`, so the helper's error handling should cover archives as well as PDFs.

One path is exempt from this check: fetches made from dynamic filtering. That is the mode, in `web_fetch_20260209` and later, where Claude writes and runs code to filter fetched content before loading it into context.